A `policyHelper` in Claude Code's managed settings stopped taking environment variables from user settings files and `--settings` files in version 2.1.323. Two places remain for anything it needs: the `env` of managed settings, and the shell that launches Claude Code. The changelog tells users to set the values in one of those.